Five is the default sample size for the schema check in Anthropic's corporate-legal tabular review, and `--sample <n>` changes it. Choosing the file format is done with `--output <xlsx|gsheets|csv>`, while the documents to review are pointed to with `--docs <path>`, whether they sit in a VDR (virtual data room) path, a Drive folder identified by its ID, or a local folder. The user is asked for the format or the document source when that option is missing. All three options belong to the `/corporate-legal:tabular-review` command.